**The schema says "optional", so why would Managed Agents want `citations`?**

*I've used `search_result` blocks with the Messages API for a while and usually drop the `citations` field. I plan to reuse the same serializer for a Claude managed agent.*

Change the serializer first. In the general schema `citations` is optional and defaults to disabled, but Managed Agents requires the field on every `search_result` block, and you should set `enabled` to `true`:

```json
"citations": { "enabled": true }
```

Setting it satisfies the input rule without changing what you read back: `agent.message` events still contain no citations. So the field is mandatory going in, while citation data is absent from those events coming out. Remember too that Managed Agents accepts these blocks only in tool results, such as a `user.custom_tool_result` event.